Claude Opus 4.5 was launched by Anthropic on November 24, 2025, and was described at the time as its most intelligent model, combining maximum capability with practical performance. It was positioned for complex specialized tasks, professional software engineering, and advanced agents. Claude Opus 4.5 featured step-change improvements in vision, coding, and computer use, at a more accessible price point than previous Opus models.